Five GiB of memory, five GiB of disk and a single CPU are what Claude has to work with when it runs code on Anthropic's infrastructure through the Claude API. Python scripts there run on Python 3.11, and data science libraries are pre-installed, so an analysis can import them directly. This isolated container is the environment provided by the code execution tool, the server-side tool that lets Claude run code in a sandbox.